An engineering manager evaluating Anthropic's On-Call Kit wants to know how detailed his team's diagnostic playbooks will get over time. He notices that the files in the repository's skills/triage/references directory differ in depth and asks whether that is an oversight.

The difference is deliberate. The reference files in that directory show a growth gradient. The file test-failures.md and its siblings represent the medium shape, what a reference looks like a few weeks in. The file `deploy-rollout.md` shows what a quarter of accreted incidents looks like. To picture both stages, he can read test-failures.md first and then `deploy-rollout.md`. The content of test-failures.md is labeled as fictional example material, so it illustrates a shape, and a team's real references are drafted from its own incident history by the Mine phase of `oncall-setup`.